**Q: For a quarterly review with a customer's executives, my instinct is to talk about business results instead of which features they clicked. Does the Common Room call-prep skill agree?**

Yes. The call-types guide in the Common Room plugin's call-prep skill says a QBR (Quarterly Business Review) should "Lead with business outcomes, not feature usage" and should surface 1-2 surprising stats. It gives the QBR three goals: review progress, align on strategy and deepen the executive relationship. Preparation means analyzing 90-day signal trends and the breadth of adoption across the customer's teams. The guide also advises arriving with a forward-looking agenda and goals for the next quarter.